Proxy Mail QA, a Claude marketplace plugin that provides test inboxes for app emails, includes six skills:

- `account-email-audit`
- `age-and-region-testing`
- `auth-regression-pack`
- `email-delivery-troubleshooting`
- `marketing-email-testing`
- `mobile-sign-up-testing`

These skills come in the plugin together with the Proxymail Qa connector, which connects to `api.proxymail.qa`.